Priya leads a small software team, and most of her afternoons go to watching a coding assistant work: she reads each step, nudges it back on course and waits for the next move. She wants to know how people who use such a tool heavily organize their work.

One place to look is a Code with Claude session listed on claude.com under the name "Stop babysitting your agents". Its description opens with the line "Stop babysitting your AI and start orchestrating it," which names the shift she is after. The listing calls the session "A walkthrough of the workflows Claude Code engineers use to get the most out of the agent," so its subject is the practice of Claude Code engineers themselves.

Priya can find the session page at https://claude.com/code-with-claude/session/tyo-stop-babysitting-your-agents.